**Why personal skills were moved to a trash folder in older Claude Code versions**

Personal skills that stopped loading and turned up in a timestamped folder under `~/.claude/skills/.trash/` match a behavior of Claude Code before v2.1.280. In those versions, Claude Code moved skill folders out of `~/.claude/skills/` when a particular file in that directory listed them. The file that triggered the move was named `manifest.json`, and the folders it listed were the ones that went to the trash location.